**Q: During a long research task in Claude Code, Claude said it couldn't search the web anymore and answered with what it had. Why? Can I switch that off?**

The session most likely hit the cap on WebSearch calls, which defaults to 200. At the cap, further WebSearch calls return a notice telling Claude to continue with the information it already gathered and to say so in its answer.

You can't turn the cap off, but you can raise it as far as you like. `CLAUDE_CODE_MAX_WEB_SEARCHES_PER_SESSION` takes a positive whole number with no upper bound; any other value, such as `0`, is ignored and the default of 200 applies. It requires Claude Code v2.1.212 or later.

```bash
export CLAUDE_CODE_MAX_WEB_SEARCHES_PER_SESSION=1000
claude
```